**My custom tool kicks off a long job, and I'd love to give Claude partial output now and the rest later. Can a single tool call get more than one result?**

Yes, with `status: "running"` on the `tool_result` block in the Claude Messages API. That value keeps the call open so later `user` messages can send more results for it. Three conditions apply. The call must be to a custom tool that the request defines, the model must have made the call directly rather than from code execution, and the request must declare the `wait_20261101` tool. A result with `completed` or `failed` ends the call.

```json
{"type": "tool_result", "tool_use_id": "call_1", "status": "running", "content": "Step 1 of 3 done"}
```